# Worked example: analyzing subscriber churn with code execution and the Files API (Python)

This example, from the Claude Academy course Building with the Claude API, asks Claude to find out why customers of a streaming service cancel. The data sits in `streaming.csv`, which lists subscription tiers, viewing habits and whether each user churned. The functions `upload`, `add_user_message` and `chat` are the course's Python helpers.

First, the CSV goes to the Files API, which returns metadata containing a file ID:

```python
file_metadata = upload('streaming.csv')
```

Next, the user message pairs a text block holding the request with a container upload block, which hands the uploaded file to the container where Claude's code runs. The predefined schema in `tools` turns on the code execution tool:

```python
messages = []
add_user_message(
    messages,
    [
        {
            "type": "text",
            "text": """Run a detailed analysis to determine major drivers of churn.
            Your final output should include at least one detailed plot summarizing your findings."""
        },
        {"type": "container_upload", "file_id": file_metadata.id},
    ],
)

chat(
    messages,
    tools=[{"type": "code_execution_20250825", "name": "code_execution"}]
)
```

From here Claude writes and runs code against the file. The response mixes three kinds of blocks: text blocks carrying Claude's explanations, server tool use blocks showing the code it chose to run (in this run, code that imports pandas), and code execution tool result blocks holding the output.

The run produced a downloadable multi-panel plot covering 500 users, with a churn rate of 38.6% and customer service interactions as the top driver. The developer decided what went in and what came out through the Files API, while Claude took on the computation and iterated on it.